The control-stock skill in Store Manager for Horoshop by MakeBox, a Claude marketplace plugin, works from recent orders and current stock. With that data it finds Horoshop (Хорошоп) products that are running out, already sold out or not selling, and it prepares a purchase list. Trigger phrases given in the plugin's listing include "what to reorder" and the Ukrainian "що закінчується".